Cowork scheduled tasks on Claude Enterprise keep consuming on their cadence whether or not anyone is watching. They are one example of a wider pattern: an agentic task that is started and left running continues to draw from the organization's consumption pool even if its owner no longer manages it. No dedicated admin control exists for this today. Members fix it by habit: scope the task, point it at the files that matter, and regularly review scheduled tasks and delete the ones no longer needed.